The call-site inventory is the search pass done before any edits in an upgrade of the `anthropic` Python SDK from 0.x to 1.x. It consists of looking through the code being upgraded for known signal strings, each of which points to something that 1.x changed or removed. Literal strings are searched with `rg -n -F`:

```
rg -n -F "with_raw_response"
rg -n -F "compaction_control"
rg -n -F "HUMAN_PROMPT"
```

Four kinds of location are excluded from the search: virtualenvs, the `.git` directory, build output and vendored code.